**Q: I've got a list of work tasks I might give an AI model. Any simple way to sort out which ones need prep from me first?**

Add a flag to each task. Claude Academy's AI Capabilities and Limitations course suggests marking whether you can lean on the model's own knowledge or need to bring the knowledge yourself via context, documents, or search. To decide, consider how well-represented the subject was in the model's training data. A task built on mainstream, well-documented, stable topics is one where you can more reasonably lean on the model. A task involving niche, local, or contested topics, or events after the model's knowledge cutoff date, gets the "bring it yourself" flag.